**Q: What comes in the ActiveCampaign plugin for Claude? Full list, please.**

The listing for the ActiveCampaign plugin names thirteen items in three groups. The first group has six components: automation-builder, campaign-strategist, contact-operations, deals-crm, deliverability-advisor and reporting-analyst. The second group is five slash commands, whose names begin with a forward slash:

```
/audience-health
/automation-audit
/campaign-report
/deal-pipeline-review
/weekly-digest
```

Two more components make up the third group. One is data-operations, which performs bulk contact operations, and the other is marketing-planner, which creates multi-step marketing plans and is read-only.